**`envHelper` paths in `managedMcpServers` entries**

The `envHelper` path of a `managedMcpServers` entry can stop the Claude apps gateway from starting. Claude Code 2.1.281 (September 23, 2026) changed the gateway so that it refuses to start when such a path begins with `\??\` or `/??/`. The reason is that current Claude Desktop refuses to run a path written in that form.